A content calendar drawn up weeks earlier can go stale quietly, with some of its posting dates already in the past. The safeguard is a check that runs before staging begins: each scheduled time is compared with now, and the business owner is asked whether a post with a passed date should be skipped or moved. Claude receives this instruction from the social-content-engine skill, part of Anthropic's Small Business plugin, as the first of its pre-staging checks.